**Leaving an IDE selection out of a Claude Code prompt**

To keep text selected in the IDE out of a prompt, a Claude Code user could press Backspace to delete the selection indicator, as of version 2.1.271 from September 14, 2026. The redesigned indicator also stopped cramping multi-line prompts, because it wrapped together with what was typed. It took the form of a pill displayed as `[⧉ …]`.